**Still going through Bedrock after the switch**

Felix's analytics team ran Claude Code through Amazon Bedrock for months, then subscribed to Anthropic's own API through AWS Marketplace. Felix assumed that his existing AWS credentials would move him over. They didn't, and even after he added the new variables, his requests kept going to Bedrock.

Two rules explain this. First, Claude Platform on AWS is opt-in in Claude Code, even when AWS credentials are present in the environment, so `CLAUDE_CODE_USE_ANTHROPIC_AWS=1` has to be set. Second, Amazon Bedrock and Microsoft Foundry take precedence in provider routing, so their variables must be unset if they are set:

```bash
unset CLAUDE_CODE_USE_BEDROCK
unset CLAUDE_CODE_USE_FOUNDRY
export CLAUDE_CODE_USE_ANTHROPIC_AWS=1
```

Felix also keeps the required `ANTHROPIC_AWS_WORKSPACE_ID` set. He starts Claude Code and runs `/status`, where the `API provider` line now reads `Claude Platform on AWS`.